**Key principle of go/no-go experiment design**

Go/No-Go Experiment Design, a phase of the risk assessment skill in Anthropic's Bio-Research plugin, covers experiments whose results tell a researcher to go ahead, pivot or stop. Its key principle concerns the order of work: "Cut right to the critical go/no-go experiment. Don't just start with easy stuff—the risk points aren't going away." The decisive test therefore comes ahead of the easy tasks in a project plan.